**Do I have to mention Claude in a product built on Managed Agents?**

*Hi! First time shipping anything on Anthropic's platform. Our app uses Claude Managed Agents behind the scenes, and our designer wants only our own name on screen. Are we required to put "Claude" somewhere?*

You aren't. For partners integrating Claude Managed Agents (currently in beta), Claude branding is optional, so an interface that shows only your own name is fine. Anthropic's branding guidelines come into play once you choose to reference Claude in the product. At that point the allowed forms are "Claude Agent", "Claude" inside a menu already labeled "Agents", and "{YourAgentName} Powered by Claude" if you have an existing agent name. Names such as "Claude Code" and "Claude Cowork" are not allowed.